**Choosing a credential for messages tied to a user profile**

A recruiting platform sends some of its Claude requests with a user profile. Its review dashboard has to show every flagged message in a Safety Case, the case Anthropic sends an organization to investigate. The dashboard's access token works for some messages, yet the ones with a user profile never load, and the developer wonders whether any credential can fetch them over HTTP.

On Claude Platform, the Safety Cases API (in beta, part of the Compliance API) treats these messages differently by credential. An access token can't read a flagged message sent with a user profile and gets a 404 error. Some Enterprise Admin API keys can read one, in some organizations.

Because that holds for only some keys and organizations, the developer needs to confirm that it applies to theirs. Otherwise, the dashboard can use the message's Transcript file in the workspace's Case bucket, if there is one.